A platform engineer at a freight company has inherited a data setup spread over many Amazon services. Some handle live events from trucks, some power a search box, and others run scheduled jobs. He wonders whether a single Claude plugin spans that range.

The Claude marketplace listing for the AWS Data Analytics plugin gives a direct answer about scope. It says the plugin covers six kinds of workflow: data lake, analytics, search, streaming, ETL (extract, transform, load) and orchestration.

The listing also names ten services used in those workflows: S3 Tables, AWS Glue, Athena, Amazon Redshift, Amazon OpenSearch Service, Amazon MSK, Amazon Managed Service for Apache Flink, Amazon MWAA, Amazon SageMaker Catalog and Amazon EMR.

His truck events fall under streaming, the search box under search, and the scheduled jobs under orchestration. To confirm the fit, he can compare his service inventory with those ten names.